`passthrough` is the `access_type` of a Claude API user profile for a company that buys API access from you, and its ID needs to stay constant within a conversation. Switching to a `passthrough` ID partway through, or switching away from one to another ID or to none, can cost the conversation its earlier thinking blocks. Expect this in conversations already in progress when you first start sending a customer's `passthrough` ID, and send the ID anyway.